A poller and a webhook handler pointed at one Claude Managed Agents self-hosted environment would compete for its sessions, because each environment is a single queue. Anthropic's claude-quickstarts repository therefore gives its five webhook-started sandbox variants an environment separate from that of the poller demos. The five share that environment along with a single agent, and both resources are created by running `ant apply .` from the `webhook-demo/` directory.